The "Email updates from Anthropic" setting, which Claude Enterprise Owners use to turn Anthropic's feature, tip, and offer emails to members on or off, saves automatically. It has no Save button and shows no confirmation message, so the position of the switch tells you the current setting. If a change doesn't save, this message appears: "Email updates from Anthropic could not be saved. You can try again."